**Q: If I make an RBAC group through the Claude API, will it show up as its own "api" kind of group?**

No, there is no separate "api" value. A group created with `POST /v1/organizations/rbac_groups` in a Claude Enterprise organization gets the source type `"direct"`, which you can see in the `source_type` field of the returned `RBACGroup` object:

```json
"source_type": "direct"
```

That is the same value used for groups created directly in other ways, such as in the organization's admin settings. The only other value of `source_type` is `"scim"`, which marks groups provisioned by the identity provider. The RBAC Groups API is limited to Claude Enterprise organizations.